**How to Update CLAUDE.md Files with the CLAUDE.md Management Plugin**

Anthropic's CLAUDE.md Management Plugin provides tools for auditing the quality of CLAUDE.md files, capturing session learnings and keeping project memory current. You can find it in the claude-plugins-official repository on GitHub, under `plugins/claude-md-management`. Its two tools are started in different ways, as shown below.

**To audit your CLAUDE.md files**

Ask for the audit in ordinary language. The claude-md-improver skill responds to requests such as these:

```
"audit my CLAUDE.md files"
"check if my CLAUDE.md is up to date"
```

The skill compares the files with the current state of the codebase. In the example in the plugin's README, the improver shows quality scores and recommended updates.

**To record what a session taught you**

Type the command itself:

```
/revise-claude-md
```

This captures learnings from the current session into CLAUDE.md. Run it at the end of a session, when that session revealed missing context.

**Before you install**

The repository's README warns that you should make sure you trust a plugin before installing, updating or using it. It adds that Anthropic does not control what MCP servers, files or other software are included in plugins, and cannot verify that they will work as intended or that they won't change.